Sorting preserved-thinking breaks on the Claude API (edits to the conversation before a replayed `thinking` block) is easiest by asking which part changed. A rebuilt system prompt (`system_rerendered`) is labeled `system_changed`. An altered tool list or tool text (`tool_set_changed`, `tool_schema_changed`) is `tools_changed`, and both parts together (`system_and_tools_changed`) give `multiple`. Dropped turns (`rolling_truncation`, `tail_kept`) give `blocks_removed`, while a summary swapped in (`compaction_summary`) gives `blocks_replaced`. A rewritten opening message (`first_message_rewritten`) shows as either `blocks_modified` or `blocks_removed`. This label is the `kind` value reported beside the `pattern` word.